A researcher has Claude Code running a long analysis on her lab workstation. From her laptop at home she asks Claude to send that session a message, but Claude finds only the sessions on the laptop itself.

She is using cross-session messaging, the Claude Code feature for messaging between sessions, and reaching past one computer has an extra condition. Claude can find her cloud sessions and her sessions on other machines only from a session that is connected to Remote Control. Connecting needs a claude.ai sign-in and the other Remote Control requirements.

The fix is to sign in on the laptop with her claude.ai account, meet those requirements, and connect the laptop's session to Remote Control before asking again. If the laptop authenticates with an API key, or through a cloud provider such as Amazon Bedrock or Microsoft Foundry, messaging stays on the same machine.